A marathon-registration site's pipeline must save the deploy state back to `main`, stay quiet when nothing changed, and survive teammates merging mid-run.

After `ant apply`, the `ant` CLI command that syncs Claude API resources with files, that state is the lockfile `claude-lock.json`. The last GitHub Actions step handles it like this:

```bash
git diff --quiet claude-lock.json && exit 0
git config user.name "github-actions[bot]"
git config user.email "github-actions[bot]@users.noreply.github.com"
git commit -am "Update claude-lock.json [skip ci]"
git pull --rebase
git push
```

The first line ends the step when the lockfile is unchanged. `git pull --rebase` is there because `main` can move during the apply, and a plain push would then be rejected.

One precondition applies: these commands commit changes only to a lockfile that Git already tracks. The developer runs the first `ant apply` on their own machine and commits `claude-lock.json` before turning the workflow on.